"Anthropic Education Report: How people check Claude's work" identifies lack of domain expertise as the biggest barrier to checking Claude's work. The finding comes from 129 Claude Academy participants who were asked what discernment looks like when they work with Claude. Claude Academy includes the report in its "Collaborating with AI" collection.